The cloud-provisioning skill in the Elastic plugin for Claude provisions and operates Elastic Cloud infrastructure. It can create, connect to, update and delete Serverless projects of three types: Elasticsearch, Observability and Security. The skill also manages traffic filters, among them IP filters and AWS PrivateLink filters. It is one of two Elastic Cloud skills listed for the plugin, the other being cloud-onboarding.